**Shift handoff: multiagent refactor session**

Ines, the refactor job is still going. It is a multiagent session on Claude Managed Agents, meaning a coordinator agent hands work to subagents on separate threads. Here is how I have been supervising it with the `ant` CLI.

**Terminal.** `ant beta:sessions connect <session-id>` is where I steer. Each intervention becomes a session event: Enter submits what you typed as `user.message`, Esc stops the running agent with `user.interrupt`, and a reply to an approval prompt goes out as `user.tool_confirmation`.

**Approvals.** Our tools use the `always_ask` permission policy, so the input line regularly turns into **Allow tool call?** (It also appears under `auto` when there is no determination.) You get **Yes**, **No**, and **No, and tell the agent why**. The third option asks for text, and the CLI passes it along as `deny_message`. I used it this afternoon to say that the migrations folder is off limits, and I suggest it whenever you refuse something.

**Blind spot.** The terminal follows the primary thread and no other. You will see what the coordinator and subagents say to each other, since those messages belong to that thread, but not the other threads themselves.

**Browser.** For the full picture, run a second command:

```sh
ant beta:sessions connect <session-id> --web
```

That serves the Console's session viewer from `127.0.0.1` and follows every thread. You do not need to give the page an API key. It communicates only with the local `ant` process, which makes the API calls, so credentials stay in the CLI.